Saving the first key for a service switches that service on in every Slack channel, so know where it will apply before you save. That save is the last of four moves for giving Claude Tag (Team and Enterprise plans) a tool after launch. You make an email address for Claude Tag, invite that address to the tool as you would a new hire with only the access it needs, and generate an API key there as Claude Tag. Work through tools one at a time. The key goes on the Claude Tag page, under `Claude’s access`, in the `Claude’s connectors` tab.